Sofia runs infrastructure for a chain of bike shops. To save effort, she tries to approve one very large block of addresses that covers every shop at once, and the Claude API rejects it with HTTP status 400. She wants to know how large a block she may use.

The beta IP Allowlist API, which manages an organization's list of IP address ranges, returned `ip_allowlist_range_too_broad`. It means a range the request adds is broader than the API accepts. The error's `details` include two fields that answer her question:

```
ip_range: string
min_prefix_length: number
```

`ip_range` is the offending range, normalized. `min_prefix_length` is the shortest prefix accepted for that range's IP version. A shorter prefix describes a wider block, so Sofia needs to swap the large block for narrower ranges whose prefixes are at least that long, then resend the list.